After swapping the model name in its configuration, a language-tutoring app starts failing whenever a learner toggles "reply only in Spanish". The Claude API returns a 400 error reading `role 'system' is not supported on this model`.

The toggle works through a mid-conversation system message, an operator instruction appended to `messages` with role `system`:

```python
{"role": "system", "content": "Reply only in Spanish."}
```

This feature is model-gated: some models accept such entries, and a model that doesn't support them answers with exactly that 400. The message points at the model choice, so the developer should check the `model` value passed to `client.messages.create` in the Anthropic Python SDK and use a model that supports mid-conversation system messages. A beta header is not the missing piece, since the feature needs none. Moving the instruction into the top-level `system` parameter instead would change the cached prompt prefix.